**My project is messy and I honestly can't tell which kind of freelancer it needs. What does the Fiverr MCP in Claude offer for a case like that?**

For projects that are more complex or ambiguous, Fiverr's MCP lets you hand a brief to Mira. Mira is Fiverr's AI headhunter, and Fiverr says she will match you with suitable freelancers or teams, so the result is not limited to individuals. The MCP has two tools with her name, `take_brief_to_mira` and `talk_to_mira`. Be ready for one possible step: submitting a brief through Mira may require you to sign in to a Fiverr account.